**I assumed deleting a Claude Platform user profile wipes everything connected to that customer, files and all. Is that right?**

No, the delete is narrower than that. `DELETE /v1/user_profiles/{id}` removes the user profile (your per-customer record) and the details you supplied for it, such as `name` and `metadata`. Two things stay in place:

* The trust and safety records that Anthropic keeps about that user profile ID are not removed.
* Your workspaces and the data stored in them, such as files and message batch results, are not removed either.

So a file that sits in one of your workspaces is still there after the profile is gone.